**Design note: authenticating a Claude API smoke test on laptops and in CI**

**Context.** The team wants one small check that the Claude Messages API answers a request. Developers will run it by hand, and the continuous integration (CI) pipeline will run a similar check. Every developer already has `ant`, the Claude Platform CLI.

**Decision for developer machines.** The check uses `curl` and borrows the credentials that the developer created with `ant auth login`. Those credentials work with `curl` and with other HTTP clients. The script wraps the call in a function:

```bash
smoke_test() {
  curl https://api.anthropic.com/v1/messages \
    -H "Authorization: Bearer $(ant auth print-credentials --access-token)" \
    -H "anthropic-version: 2026-10-21" \
    -H "content-type: application/json" \
    -d '{
      "model": "claude-opus-5-6",
      "max_tokens": 256,
      "messages": [{"role": "user", "content": "hi"}]
    }'
}
```

**Why the token is fetched inline.** The command substitution `$(ant auth print-credentials --access-token)` runs each time the function runs. That command looks at the token's expiry: if the token is expired or nearly so, the CLI refreshes it before printing. Fetching at call time lets the check benefit from that refresh, so the script contains no refresh logic of its own.

**Decision for CI.** The pipeline does not reuse a developer's `ant auth login` credentials. For CI, the method to use is Workload Identity Federation, and the pipeline's calls to the Claude API authenticate that way.

**Consequence.** The two environments can send the same request body to `claude-opus-5-6`, but they obtain their credentials by different routes.